A `SessionStore` in the Claude Agent SDK mirrors session transcripts to your own external backend, and three needs commonly lead people to use one. The first is multi-host deployment: serverless functions, autoscaled workers, and CI runners have no shared filesystem, and a shared store lets replicas resume each other's sessions. The second is durability, since local containers are ephemeral while an external store survives restarts and redeploys. The third is compliance and audit, because transcripts stay in storage you already govern, under your own retention rules, encryption, and access controls.